Crossing 100K tokens in a prompt multiplies the per-token rates by five on one of Anthropic's models. A longer prompt is billed at $0.50 input / $2.50 output per million tokens (MTok), while a prompt at or under the 100K mark gets $0.10 / $0.50. This prompt-size pricing belongs to Claude Haiku 5.5, so a cost estimate for it has to account for prompt length.